Mei operates an internal gateway that forwards prompts from many applications and measures their size first. She is writing a lookup table of failures tied to the request payload itself, and her first draft assumed that all of them return 400.

The gateway calls the Claude API endpoint `POST /v1/messages/count_tokens`, which counts tokens without creating a Message. Its request-body codes, reported in `error.details.error_code`, fall under two statuses:

| Code | HTTP status |
|---|---|
| `request_body_encoding_invalid` | 400 |
| `request_body_encoding_unsupported` | 400 |
| `request_json_values_limit_exceeded` | 400 |
| `request_body_too_large_after_decoding` | 413 |

A handler that inspects the body only on 400 responses would miss the last row. Mei should read the error code on 413 responses as well, so that `request_body_too_large_after_decoding` gets recorded.